**My `for event in stream` loop finished without an exception, so the Claude Managed Agents turn is done, right?**

Not necessarily. The event stream you open with `client.beta.sessions.events.stream(session_id=session.id)` in the Python SDK's beta namespace can end with no error before the agent's turn is over. It can also fail outright. Falling out of the loop therefore tells you only that this particular stream closed.

Treat the turn as finished only after you have read the status event that ends it: `session.status_terminated`, or `session.status_idle` with a `stop_reason.type` other than `requires_action`. If the stream closes or raises before you see one of those, reconnect by opening the stream again, and keep reconnecting until that status arrives.